**Set up Claude Platform** is what the Linked billing approval page offers when the signed-in account belongs to no Claude Platform organization. It opens the Claude Console so the person can create an organization, then brings them back to the approval. Requests billed to the new organization get the `user_profile_not_billable` error until it has billing set up. Linked billing is in beta on the Claude API.